If three tabs of a Claude Docs document hold text, downloading it through the Compliance API produces a ZIP archive of three Word (.docx) files. Only the current text is in them: edit history, comments, and uploaded files stay out. This download, available to Claude Enterprise organizations, is a beta feature. Using the document's artifact ID from List code artifacts, send this request:

```
GET /v1/compliance/apps/code/artifacts/{artifact_id}/content?multi_file_format=zip
```